**New to Claude Code here. If I just describe an app in English, do I get less help from the `claude-api` skill than if I memorize its subcommands?**

You get the same kind of help. The skill, bundled with Claude Code, handles an ordinary request:

```text
Build a streaming chat UI with the Claude API in TypeScript
```

It also accepts subcommands for particular jobs, such as a model migration or setting up an agent on Claude Managed Agents (beta):

```text
/claude-api migrate this code base to the latest Claude Opus model and re-tune effort
```

```text
/claude-api managed-agents-onboard
```

In all three cases the skill loads documentation for the relevant language and guides Claude through the implementation with current API patterns and best practices.